Tomás writes an MCP (Model Context Protocol) server for a warehouse team. He wants its stock-lookup tool ready in Claude Code on the first turn, but his server is slow to start and he worries about holding up every session.

Setting `"anthropic/alwaysLoad": true` in the tool's `_meta` object fits his case. Claude Code then loads that tool upfront instead of deferring it behind tool search, the default mechanism that loads MCP tools on demand. Startup doesn't wait for his server because of this value.

```json
"_meta": {
  "anthropic/alwaysLoad": true
}
```

The people who install his server keep control. Anyone configuring it can still defer all of its tools, including the one he marked, by setting `"alwaysLoad": false` in the server's entry of their MCP configuration, which requires Claude Code v2.1.287 or later.